**Q: Am I right that creating a federation rule and listing federation rules hit the same URL in the Claude API, just with different methods?**

Yes. Create Federation Rule and List Federation Rules both use `/v1/organizations/federation_rules`:

```
POST /v1/organizations/federation_rules
GET  /v1/organizations/federation_rules
```

A **POST** to that path creates a federation rule, and a **GET** lists the federation rules. Federation issuers follow the same arrangement on their own path, `/v1/organizations/federation_issuers`.

The two calls also share their authentication requirement, an OAuth access token with the `org:admin` scope. You can obtain it with `ant auth login --scope org:admin` or from a workload identity federation (WIF) rule. Requests made with an Admin API key are not accepted on these beta organization endpoints.